# Global, Client and Call: Three Scopes of Tracing Configuration in the Anthropic TypeScript SDK

OpenTelemetry tracing, which records operations as spans, can be configured for the Anthropic TypeScript SDK at three widths: globally, for one client, and for one request.

The widest scope is the global registration. After an application has run `trace.setGlobalTracerProvider(provider)` from `@opentelemetry/api`, where `provider` is its tracer provider, a bare `new Anthropic()` is enough. A `messages.create` request from that client is traced although the constructor was given no `openTelemetry` option.

The middle scope is the constructor. Its `openTelemetry` option accepts two kinds of value. An object configures tracing, and `false` produces a client whose tracing is off.

```typescript
const client = new Anthropic({
  openTelemetry: { tracerProvider: provider, traces: { contentMode: "content" } },
});
const quietClient = new Anthropic({ openTelemetry: false });
```

The two settings in the object are at different depths. The key `tracerProvider` is a direct child of `openTelemetry`. The key `contentMode` is reached through `traces`, so its full path is `openTelemetry.traces.contentMode`.

The narrowest scope is a single call. SDK request options are passed apart from the request body, as the second argument of `messages.create`, and they can carry an `openTelemetry` object of their own. A conversation ID is supplied this way:

```typescript
const message = await client.messages.create(
  { model: "claude-opus-5-6", max_tokens: 1024, messages: [{ role: "user", content: "Hello, Claude" }] },
  { openTelemetry: { conversationId: "conv_42" } },
);
```

In this call the first argument holds only `model`, `max_tokens` and `messages`. The value `conv_42` travels in the second argument and applies to this one request.